Priyanka joined a logistics company whose IT group manages the organization in Anthropic's Enterprise Admin Console. On her first morning she wants Claude Code, Anthropic's agentic coding tool for the terminal, to work the way the company set it up, and she wonders whether she has to track down which cloud provider or gateway her team uses.

Claude Code 2.1.330 added sign-in to organizations managed in the Enterprise Admin Console. She runs one command:

```bash
claude auth login
```

After that sign-in, Claude Code applies her organization's settings and uses the organization's cloud provider or gateway. For a company whose organization lives in that console, the login step is what brings in both the settings and the route that model requests take, starting with version 2.1.330.